**Which copy of a custom Agent Skill counts as the master when engineers edit it in Claude Code and our backend uses it through the API? Is there a built-in sync to switch on?**

Neither deployed copy should be the master. Keep the Skill's source files in Git as the single source of truth. Custom Skills don't sync across the API, claude.ai and Claude Code, so there is nothing to switch on, and each surface needs separate uploads and management.

An organization that deploys to several surfaces should implement its own synchronization process to keep them consistent. In your case, engineers commit their edits to the Git repository, and your process delivers the approved files to both Claude Code and the API.